**Update Bundle Plugins: read first, then merge**

Update Bundle Plugins treats the list you send as complete, so any plugin missing from it is removed, and a removed plugin can't always be added back. If you keep your own copy, fetch the Bundle's current list and merge in plugins added since your last request. People can change the list by editing it in claude.ai, which read-only mode doesn't prevent. Connecting a credential can change it too: for some services, claude.ai then adds Anthropic's plugin for that service. The endpoint is part of the Claude Tag API, in beta for Claude Enterprise organizations only.